Certain multi-step jobs come around again and again. A person who delegates work to Claude in Cowork, where Claude reads, edits, and produces outputs from files, folders, and apps, has a specific way to run such recurring jobs. The Claude Cowork feature to use when the same work repeats is called scheduled tasks.